**Q: What's the URL format for a link that opens Claude Code? Shortest possible version?**

Every Claude Code deep link begins with `claude-cli://open`. On its own, that is the minimal form, and it opens Claude Code in your home directory with an empty prompt:

```text
claude-cli://open
```

Three optional query parameters can follow it. `q` holds URL-encoded text to pre-fill in the prompt box. `cwd` is an absolute path to use as the working directory. `repo` is a GitHub `owner/name` slug that Claude Code resolves to a local clone it has seen before. A link that uses two of them looks like this:

```text
claude-cli://open?repo=acme/payments&q=Check%20recent%20commits
```

The link opens only on a machine where you have already sent a prompt in an interactive Claude Code session, since that registers the handler.